The Claude API's beta webhooks include four `BetaWebhookVaultCredential...EventData` types:

- `BetaWebhookVaultCredentialCreatedEventData`: `vault_credential.created`
- `BetaWebhookVaultCredentialArchivedEventData`: `vault_credential.archived`
- `BetaWebhookVaultCredentialDeletedEventData`: `vault_credential.deleted`
- `BetaWebhookVaultCredentialRefreshFailedEventData`: `vault_credential.refresh_failed`

Besides `type`, each object has `vault_credential_id` for the credential that triggered the event, `vault_id` for the vault that owns that credential, `organization_id`, `workspace_id` and `id`. The `id` field is deprecated, and `vault_credential_id` should be used instead.